**I'm writing a change ticket for swapping the CA behind the server certificate we provide to our Claude Enterprise MCP tunnel. What sequence should it list?**

Open with preparation: a terminal with OpenSSL 3 and access to each install, an Owner, room under the tunnel's limit of two certificate authorities (CAs), and the chart version and digest for any `helm upgrade`. Then list these steps in order:

1. Record the old CA's fingerprint.
2. Create the new CA.
3. Add the new CA to the tunnel, with an Owner.
4. Deploy a certificate from the new CA.
5. Stop serving the old certificate.
6. Test the tunnel with a tool call.
7. Have an Owner revoke the old CA.

Revocation belongs last, because any install still using a revoked CA fails requests immediately. This sequence applies only when you supplied the server certificate.